**Questions and answers: how a Claude Code plugin shapes a session**

*Can a plugin change the way Claude writes its replies?*
Yes, through output styles, which alter the formatting and phrasing of responses. Each style is a file at `output-styles/<name>.md` with frontmatter such as `name`, `description` and `keep-coding-instructions: true`. If `my-plugin` includes a style named `terse`, the `/output-style` list shows `my-plugin:terse`.

*Can it change the interface colors?*
That is the job of a color theme, saved as `themes/<slug>.json`:

```json
{
  "name": "Dracula",
  "base": "dark",
  "overrides": {
    "claude": "#bd93f9",
    "error": "#ff5555"
  }
}
```

This theme shows up in `/theme` as `Dracula`, with a mark indicating that it comes from `my-plugin`.

*Can it keep Claude informed about a log file during the session?*
A monitor does that. It is a shell command run in the background from the start of the session to its end, and its printed output is delivered to Claude as notifications. One example is `[{"name": "error-log", "command": "tail -F ./logs/error.log", "description": "Application error log"}]`.

*Does a monitor have to start with the session?*
No. With a `when` field, Claude Code instead starts the monitor the first time a named skill runs.

*Will the same components load for people on claude.ai or in Cowork?*
A different set of plugin components loads on claude.ai and in Cowork than in Claude Code. Check which components are supported there before relying on a particular one.